Apollo.io, a sales connector in the Claude marketplace, lets users keep the prospects that they find in Apollo's database. People are saved as contacts, and companies are saved as accounts. Users can organize those saved records in lists. The listing presents this as the step that follows surfacing hiring, funding, and headcount-growth signals from company data and job postings.